The first `ant` command in a GitHub Actions workflow authenticates to Anthropic's Admin API, and the second, reading the same identity token file, presents a JWT that has already been used. By default that reuse isn't accepted, because the token carries a `jti` claim and such JWTs are good for one exchange. With the federation environment variables, the workflow must write a fresh JWT to the file ahead of every process and every refresh. A series of `ant` commands calls for something that keeps the access token from one command to the next: a federation profile.